**Q: I'm debugging failed trace deliveries from Anthropic to our collector. I gather the error that Terraform surfaces is only a short summary and won't include what our server sent back. True?**

True. For an Anthropic telemetry destination, the `last_error` message in `delivery_health.traces` describes the most recent failed delivery, and it never contains the endpoint's response body, a header value, a network address or TLS details. You read it through the `anthropic_beta_telemetry_destination` data source in the Anthropic Terraform provider.

In practice, a message such as `HTTP error (status 503)` gives the status code without the body your endpoint returned, and `TLS failure` names the category without any TLS specifics. The companion field `last_error_at` gives the time of that failure.